**Q: Our team keeps plugins in a git repo. How do I get that repo to show up for people in Claude Desktop, and will they see our updates?**

On a third-party (3P) deployment, the key for this is `allowedPluginMarketplaces`. Claude Desktop v1.17377.1 (2026-06-30) added it as a managed configuration key, meaning a setting that administrators provision. Git repositories configured in it appeared as marketplaces under the Organization tab of the plugin Directory. Updates were handled as well: the same release changed the Directory to refresh admin-configured marketplaces automatically when their source repository updated. The notes for later releases, v1.18286.0 (2026-07-02) and v1.19367.0 (2026-07-07), labeled `allowedPluginMarketplaces` as beta.